**Q: Our authorization server insists on a client. Where does the client ID go for workload authorization grants, and can I put two MCP servers in the same entry? It's Keycloak.**

Set `client_id` on the server's entry in `agent_identity.wag.authorization_servers`, in the self-hosted Claude Managed Agents settings file. It's needed only when the authorization server requires a client. As for two servers: with Keycloak, `urls` must contain just one MCP server's full URL.

```yaml
agent_identity:
  wag:
    authorization_servers:
      - issuer: https://login.example.com
        client_id: cma-deployment-1
        urls:
          - https://mcp.example.com/tickets
```

While editing, leave every token endpoint out of `agent_identity.direct.audiences`. Were one listed, an MCP server could offer an agent token there as a grant. Workload authorization grants are in beta.